A travel booking assistant forwards each text message from a hotel into the conversation as its own `user` message, word for word. Meanwhile a reservation request may be pending as an async tool call on the Claude Messages API, meaning that it was answered with `status: "running"` and its result comes later.

A forwarded "Booking confirmed" can be mistaken for the pending call's result. Two changes are called for when an application relays outside text. Its code should say where the text came from, for example by adding "The following is a text message from the hotel" ahead of it. The text also should not be sent as a `user` message on its own. Charging the traveler's card remains a risky step, so the payment function checks the application's own booking records and doesn't depend on how Claude read the hotel's message.